A scheduler written for a subtitle-translation pipeline keeps a counter of Claude API calls, sleeps when the counter is full, and zeroes it when the wall clock reaches the next minute. Its author assumed that the API hands out a fresh allowance at each minute mark.

The Claude API does not work in fixed windows. It rate-limits with the **token bucket algorithm**, in which capacity is continuously replenished up to the organization's maximum limit and is not reset at fixed intervals. No special moment restores everything, and capacity starts coming back while the scheduler is still asleep.

A steady flow of requests matches this behavior better than a sleep-then-flood cycle. The flood also carries a risk: short bursts can exceed the limit and trigger rate limit errors, because a limit may be enforced over shorter intervals.